**Q: I'm re-sending the same large file with every Claude request, which feels silly. Also, how do I get back a file that Claude generated?**

The Claude Files API handles both. For input, you upload the file a single time and then refer to it by its `file_id` in later requests, so the contents don't have to be attached again and again. For output, the Files API lets you download files created by skills (packages of instructions and optional scripts that Claude uses for a task) or by the code execution tool. A typical flow would be uploading a dataset once, referencing its `file_id` across several requests, and downloading the file that code execution produces.